The Claude Team plan for scientists is a plan that Anthropic announced on Aug 27, 2026. With it, Anthropic said it was opening 10,000 Claude seats for one year, each either free or discounted. The plan is aimed at people who run labs, and it lets them put Claude in front of their whole team. In Anthropic's changelog, the announcement is listed under the product Claude and the account type Team.